Claude Opus 4 is retired everywhere except on Claude Models on Google Cloud (Google managed), and Claude Opus 4.1 is retired except on that platform and Bedrock. Anthropic's model price table still shows both with identical USD rates per million tokens: $15 for base input, $75 for output, $18.75 for writes to the 5-minute prompt cache, $30 for writes to the 1-hour prompt cache, and $1.50 for cache hits and refreshes, meaning reads of a cached prompt prefix.